**Storing a meeting's times and outcome in HubSpot**

Three time-related properties appear on a meeting record in HubSpot's CRM API: `hs_meeting_start_time`, `hs_meeting_end_time` and `hs_timestamp`, and the last must be sent when the record is created. The title, body and result of the meeting go in `hs_meeting_title`, `hs_meeting_body` and `hs_meeting_outcome`. Together these six make up the key properties of the `meetings` object, according to the `hubspot` plugin's endpoint reference in anthropics/claude-tag-plugins.

```
POST /crm/v3/objects/meetings
{"properties": {"hs_meeting_title": "Quarterly review", "hs_meeting_body": "Reviewed open deals", "hs_timestamp": "2025-05-20T13:00:00Z"}}
```